The server certificate made by `/create-docker-mcp-tunnel` (mcp-tunnels plugin) uses an RSA 2048 key, has the tunnel domain as its CN, is signed by the user's CA, and is valid 90 days. Its extensions come from the file `data/tls.ext`, whose `subjectAltName` covers the tunnel domain and its wildcard:

```bash
cat > data/tls.ext <<EOF
subjectAltName = DNS:${TUNNEL_DOMAIN},DNS:*.${TUNNEL_DOMAIN}
authorityKeyIdentifier = keyid,issuer
extendedKeyUsage = serverAuth
EOF
```